**We want profiles of several companies in one Claude response. Surely I need to write a separate sample block for every company?**

One sample can cover them all. Anthropic's market intelligence example prompt contains a single `<competitor>` block for a placeholder company called "Rival Inc", with name, overview, SWOT and strategy fields. The prompt then ends with:

```text
Now, analyze AcmeGiant and AcmeDataCo using this format.
```

The sample reply in that example holds two `<competitor>` blocks, one for AcmeGiant and one for AcmeDataCo, each with the same structure as the Rival Inc block. To use the pattern, write the format once with a stand-in name, then list the real items you want Claude to process.